**Getting the buffer, length and sample rate of raw Zoom Video SDK audio**

To process raw audio, the Zoom plugin's Linux session-join example points to three values: the buffer as a `char*`, its length as an `unsigned int`, and the sample rate as an `unsigned int`. They come from `GetBuffer()`, `GetBufferLen()` and `GetSampleRate()` respectively. In the example these lines are left as comments inside `onMixedAudioRawDataReceived`, so nothing is processed as written. All three are called on `data_`, the callback's `AudioRawData*` argument.

```cpp
// char* buffer = data_->GetBuffer();
// unsigned int len = data_->GetBufferLen();
// unsigned int sampleRate = data_->GetSampleRate();
```